**I've got the ID of a report my agent produced. How do I pull its contents into a `[]byte` in Go?**

Request it with `client.Files.Download`, read the response body to the end, and close the body. Mind the namespace in the Anthropic Go SDK: the listing scoped to a Claude Managed Agents session goes through `client.Beta.Files`, whereas this download goes through `client.Files` and takes `anthropic.FileDownloadParams{}`.

```go
resp, err := client.Files.Download(ctx, f.ID, anthropic.FileDownloadParams{})
if err != nil {
    panic(err)
}
data, err := io.ReadAll(resp.Body)
resp.Body.Close()
if err != nil {
    panic(err)
}
```

`f` is the file entry from the session listing, and `data` holds the bytes. Confirm that `f.Downloadable` is true first, because downloading a file where it is false fails with a 400.